An independent game developer needs a poster for his space adventure and expects that a request about a video game will bring back bright mascots and comic lettering. He wants to know whether the subject changes how seriously the design is handled.

With Anthropic's canvas-design skill, part of the anthropics/skills GitHub repository, it should not. In its instructions for creating the canvas, the skill tells Claude that for any type of content, even when the user requests something for a movie, game or book, the approach should still be sophisticated. The passage is flagged as important and continues: "Never lose sight of the idea that this should be art, not something that's cartoony or amateur."

A novelist asking for book artwork or a filmmaker asking for a movie poster falls under the same instruction as the developer.